A language tutoring app shows students whatever text comes back from Claude. Some replies end mid-sentence, and others are empty because Claude was asking for a dictionary tool. The developer's code never looked at why generation ended.

Each successful Claude Messages API response carries that reason in `stop_reason`, and handling code should always check it. In Python, a `match` statement gives each situation its own handler: a tool call, truncation by the token limit or the context window, a paused server-tool turn, and a refusal. The default case covers `end_turn` and other values by returning the first text block. The `handle_*` functions are the app's own.

```python
def handle_response(response):
    match response.stop_reason:
        case "tool_use":
            return handle_tool_use(response)
        case "max_tokens":
            return handle_truncation(response)
        case "model_context_window_exceeded":
            return handle_context_limit(response)
        case "pause_turn":
            return handle_pause(response)
        case "refusal":
            return handle_refusal(response)
        case _:
            return next(
                (block.text for block in response.content if block.type == "text"),
                "",
            )
```

Apps that use structured outputs or strict tools should also add a case for `schema_enforcement_failed`.